The lead developer of a crossword puzzle app shipped three features with Claude Code last week, but the company's usage export has no rows for her on any of those days. A colleague retries with `limit=1000`, follows every `next_page` cursor, and still finds nothing. It turns out she signs in with her Max plan.

Her sign-in method explains the gap. When someone signs in to Claude Code with a Claude subscription plan, such as Pro, Max, Team, or Enterprise, the activity is attributed to their claude.ai organization. The Claude Code Analytics API returns only usage authenticated against the Claude Console organization, so paging deeper cannot surface her sessions.

Three tools track subscription usage. The Claude Enterprise Analytics API serves Claude Enterprise organizations only, and the Analytics dashboard in claude.ai is offered on Team and Enterprise plans. For a Max user, the one that applies is OpenTelemetry export from Claude Code, which works on any plan.